**Q: Checking that I read the Research Desk design properly: each analyst has two sub-agents under it, and its analysis gets judged against a rubric file?**

You have it right on both counts. In the Research Desk workshop app from anthropics/cwc-workshops, each filing analyst agent uses the multiagent feature of Claude Managed Agents to coordinate two sub-agent specialists. One is a financials extractor and the other is a risk analyst.

Grading uses the Outcomes feature. Every analysis runs as a `user.define_outcome` against the rubric stored in `prompts/analyze_rubric.md`. The same `prompts/` directory also holds the system prompts for the head of research, the analyst and the specialists, along with the analysis task and the weekly memo task.